A 400 error can follow when a Claude Enterprise export changes its sort order but reuses a saved position. In the Compliance API's organization-wide List chats query, an `after_id` obtained under `order_by=created_at` (the default) fails under `order_by=updated_at`, and the reverse also fails. Date filters follow the same pairing, with `created_at.*` for creation order and `updated_at.*` for update order. Both the opaque cursor and the time bounds are tied to the sort key chosen by `order_by`.